**Archive and restore for tag keys and values**

Archive and restore are actions that an organization owner takes on the claude.ai tags page (https://claude.ai/admin-settings/tags). They apply to a project tag key or to a value on a tag key's list. Archiving modifies no project. Tags already on projects stay there, and the Claude Admin API, where project tags are in beta, goes on returning them.